**I never configured anything for compaction in Claude Code. When will it compact my conversation?**

That depends on the model. The auto-compact window is how full the context window can get before Claude Code compacts the conversation. With none set, the base rule is that Claude Code compacts at the model's context limit, but there are exceptions. Sonnet 4.6 and Opus 4.6 without extended context compact at the 200K boundary. Current models with a native 1M window (the Fable models, Sonnet 5 and later, Haiku 5.5, and Opus 4.7 and later) compact near 400K tokens, or later in some cases, and at 200K if you set `CLAUDE_CODE_DISABLE_1M_CONTEXT=1`. An unrecognized model ID compacts at the window Claude Code assumes for it. Cloud sessions can compact before any of these thresholds.